`last_used_at` is an RFC 3339 timestamp on a Bundle credential returned by the Claude Tag API (beta, Claude Enterprise organizations only). It records when the credential was last used. The value is `null` until the first use, which the Python SDK represents as `None`, and it can lag behind the most recent use.